**Where does the contract-review skill in Anthropic's Small Business plugin get contracts from if I use DocuSign?**

It gets them from your DocuSign envelopes that are still awaiting signature. The Small Business plugin is published by Anthropic in the anthropics/knowledge-work-plugins repository on GitHub, and its contract-review skill includes a reference file named `docusign-fetch.md`. That file instructs Claude to use the DocuSign MCP connector, which exposes DocuSign actions as tools Claude can call, to pull envelopes awaiting signature. The purpose is to obtain the contracts inside those envelopes so that Claude can review them. The file's full path in the repository is `small-business/skills/contract-review/reference/docusign-fetch.md`.